**Runbook: `ant` worked last month and misbehaves today**

Use this entry when the `ant` CLI for the Claude API has been running on a profile, the named settings and tokens that `ant auth login` stores, and its results have changed. Begin by gathering two readings.

```sh
ant auth status     # winning credential source, active workspace
ant profile list    # the profiles on this machine
```

**Case A: the usual profile now fails authentication.** Log in again before investigating anything else. Refresh tokens have a hard expiry that regular use does not extend, so even a profile used daily eventually stops working. If the failing client is the Ruby gem, check its own guidance first.

```sh
ant auth login --profile <name>
```

**Case B: the status names an environment variable as the winner.** An exported `ANTHROPIC_API_KEY` or `ANTHROPIC_AUTH_TOKEN` is taking priority over the profile. Unset it, or strip it for one command:

```sh
env -u ANTHROPIC_API_KEY -u ANTHROPIC_AUTH_TOKEN ant models list
```

Do not assign `ANTHROPIC_API_KEY=""`. The blank value keeps its precedence, and `ant` then authenticates with an empty key.

**Case C: calls succeed, but an agent, session or file is missing.** The usual explanation is a token scoped to a workspace other than the one where the resource was created. Compare the active workspace in the status output with the one you expected. If another profile in the list is bound to the right workspace, make it the default:

```sh
ant profile activate <name>
```

A recent login under a different profile name can lead to Case C, because a login that names a profile also makes it the active one.